**Keeping priorities, mute list and tone with daily briefings**

A person who runs a morning briefing and an evening wrap in Claude Cowork has preferences that should travel with those runs: their priorities, their mute list and the tone they like. These stay attached to the briefings and wraps when the user takes the Daily working folder, where both are written, and creates a project from it.